The first mockup for a music-licensing portal shows a form where a record label types its Claude login into the portal, so that the label can pay for the Claude usage itself. Linked billing, a beta feature of Claude Platform OAuth, starts in a different way.

The portal shows a "Link your Claude organization" button. A user at the label clicks it, and the browser sends the click to the portal's back end. The back end then redirects the browser to Claude's approval page on `auth.claude.com`. The person signs in there, on Claude's page, and approves the portal's app. Approval requires the Admin or Billing role in the label's Claude organization.

The mockup therefore needs a button and a redirect in place of the form. Endpoints, parameters, and behavior can change during the beta, and production use might not be suitable.